A vending-machine operator's assistant pushes firmware to a machine that drops offline mid-update. The developer set a five-minute cap on pauses and expected the API to step in, yet the technician's chat stays frozen for forty minutes.

The cap was declared on the wait tool of async tools, a Claude Messages API feature for Claude Opus 4.8 and newer models:

```json
{ "type": "wait_20261101", "name": "wait", "max_wait_seconds": 300 }
```

The API passes `max_wait_seconds` on to Claude and does nothing more with it. During a wait, it keeps no connection open and measures no timeout; the `wait` call simply stays unanswered on the application's side. The fix is a timer in the application: start it when the `wait` call arrives, and answer that call once the firmware result comes in or 300 seconds pass. The optional `timeout_seconds` input that Claude may set isn't acted on by the API either.